Shared request code that calls several Claude models faces a mismatch: one model may think without being told to, while another answers with no thinking unless the request asks for it. Separate branches aren't needed among models that support adaptive thinking. A single field in the Messages API request works for both kinds and leaves it to Claude to judge whether and how long to think:

```python
thinking={"type": "adaptive"}
```

That Python keyword argument sets the `thinking` parameter's `type` to `adaptive`, the switch for adaptive thinking.